**I came across something called ToolUniverse while browsing Claude stuff. What is it, and where would I find it?**

ToolUniverse is a plugin listed in the Claude marketplace on claude.com. You can find its listing at https://claude.com/marketplace/plugins/tooluniverse. The listing sums up the plugin with a one-line tagline: "Democratizing AI scientists with ToolUniverse." That phrase is the listing's own description of the plugin's aim, and it points to AI scientists as the theme. Alongside the tagline, the marketplace page shows the developer tier, which is Verified, and a "What's included" area that lists a connector which runs on your computer.